A quality reviewer notices that an AI model's chat reply says the lesson includes an exit activity, but the attached lesson file has none. She needs an automated grader that won't accept the claim. The sample LLM-as-judge system prompt in the evals README of anthropics/k12-teacher-skills addresses this. It tells the judge model that it will receive the lesson-plan documents as attached files, the model's final chat response, and a rubric. Then it sets this rule:

```
  - Judge criteria in the `M` (Model Scaffolding) bucket against the chat
    response. Judge all other criteria against the attached documents — the
    content must actually be present in the documents, not merely claimed in
    the chat response.
```

So only `M` criteria are graded on the chat reply. For every other criterion, the judge is told to look in the documents themselves.